Months ago, someone on Devon's team flipped a switch to get Claude's requests past a picky corporate proxy, and nobody remembers where. Devon now maintains the team's Claude Code self-hosted environment (public beta on Team and Enterprise plans), whose runners execute cloud sessions inside the company network.

His test runner's log has an `auto mode server check` line ending `off reason=variable_off`. This reason points to `CLAUDE_CODE_AUTO_MODE_SERVER`, and at least one request went without auto mode's server-side classifier review. Because the variable was turned off on account of a proxy, Devon first has the proxy pass the review through. Then he removes the variable where it is set, such as the wrapper script, the runner's environment variables, or the `env` setting. He does this on the test runner first, restarts it, and tests in a new session. The runner and session both need Claude Code v2.1.341 or later.